**Troubleshooting: a member cannot see the Security posture page in claude.ai**

*Symptom.* You set up a custom role so that a colleague could use the Security posture page, and the colleague still cannot see it.

First confirm that the colleague is looking in the right place. The entry is **Security posture** under **Organization settings**, at https://claude.ai/admin-settings/security-center. The page that opens is titled **Security Center**, so a different heading does not mean a wrong page. Then work through these causes.

**The role type is not Custom.** Look up the member on the Members page. Custom roles open the Security posture page only for members whose role type there is **Custom**. A member listed as **User** or **Admin** gets no access to this page from any custom role.

**The role is held in the parent organization.** Every source of access has to be held in your own organization. A role in its parent organization does not satisfy that condition.

**The custom role has no Security posture row.** That row, on the role's **Admin permissions** tab, is what carries the **Can view** and **Can manage** settings. It is unavailable to organizations on a HIPAA-ready Enterprise plan. Without it, three roles remain that open the page: **Owner**, **Primary owner**, and a custom role with **Owner access**.

**None of the member's roles grants access.** The page recognizes ownership-level access (Owner, Primary owner or Owner access), then **Can manage**, then **Can view**, and uses the earliest one that fits the member. Someone who matches none of the three is not shown the page at all.